**Team plan: is `availableModels` a hard block in Cowork, or cosmetic?**

That depends on where the Cowork session runs. With a non-empty `availableModels` list in server-managed settings on a Team plan, the Cowork model picker in the Claude Desktop app normally hides or greys out unlisted models, for local and remote sessions alike. Remote Cowork sessions add a real check, since the server examines the user's pick and rejects a model outside the list. When the session runs on the user's own machine, nothing beyond the picker enforces that list.